A technician is preparing a machine with no internet connection to read scanned contracts and assumes local software will simply work. That is mostly true for the contracts skill of Anthropic's Claude for Healthcare plugin. Its documents server makes no outbound network connections itself, and extraction shells out to the local programs `lit` and `pdftotext`. The exception is OCR in liteparse, the extractor that handles scans. On its first run it fetches a ~15 MB tesseract language file, `eng.traineddata`, from a CDN and caches it under `~/Library/Application Support/tesseract-rs/tessdata/` or the platform equivalent. On an airgapped host she must pre-stage that file and set `TESSDATA_PREFIX`, or extraction of scans fails with no obvious cause. Text-layer extraction needs no network:

```bash
lit parse --no-ocr
```